`prStatusFooterEnabled` set to `false` makes Claude Code skip the prompt footer's check for a pull request or merge request, and the footer's status badge is not shown. The key belongs in `~/.claude.json`:

```json
{
  "prStatusFooterEnabled": false
}
```

A session you attached to from agent view is an exception in one respect: it can still show a plain link to a pull request linked to that session.